An operations analyst named Yuki is writing a status page that shows a green mark beside each tunnel certificate still trusted and a grey mark beside each retired one. She looks at the certificate's JSON for a true-or-false "active" flag and finds none.

The field she needs is `archived_at` on the `BetaTunnelCertificate` object, which the Tunnels API of the Claude API uses to describe a CA certificate attached to a tunnel. While the certificate is still in the trusted set, `archived_at` is null. Once the certificate has been archived, the field holds an RFC 3339 datetime string saying when that happened, in a form like `"2019-12-27T18:11:19.117Z"`. Yuki can show green for null and grey, with the date, for a timestamp.

The Tunnels API is in research preview, may change without a deprecation period, and requires the header `anthropic-beta: mcp-tunnels-2026-06-22`.